# Worked Example: A Grant Draft and the Wrong Google Drive

Suppose an owner using Anthropic's Small Business plugin asks for help with a grant application, and the `grant-rfp-writer` skill wants past submissions from a connected Google Drive. That Drive happens to belong to another company. The plugin's shared file `tenant-scope.md` was written against this risk: lacking an opportunity-feed connector, the skill falls back to the other company's Drive and takes that tenant's confidential project notes for the owner's past performance. The connector itself gives no sign of whose Drive it is.

**Case A: the check happens first.** The first rule limits a document store (Google Drive, M365, Notion or Dropbox) to the owner's own files. Before reading, Claude is instructed to compare the account's email domain or display name with the `## Business context` block, which records the business name and website domain, or to confirm that the owner named the folder or file in this session. Here the domain differs and the owner named nothing. The instruction is to stop and ask in one line: "The Drive connected here looks like <account>; is that yours, or should I use an upload?" No file is opened before the owner replies. The same question applies if no business context exists yet.

**Case B: the mismatch surfaces late.** Some notes were already read. The fourth rule says material from a mismatched store is discarded, not summarised. Claude is told to say that the read happened, drop the notes from the working set, and carry none of their content into a deliverable, which in this case is the grant draft.